**The binder-gauntlet skill: two sets of checks and a list for the lab**

Binder-gauntlet is a skill in Anthropic's anthropics/life-sciences GitHub repository for validating de novo designed protein binders. Its per-design checks fall into two parts. Part A, the binding-validation gauntlet, has eleven checks: out-of-objective re-prediction (A1), monomer refold (A2), controls (A3), a consensus rule (A4), a function/epitope test (A5), a specificity panel (A6), binding-dead mutants (A7), self-association (A8), native context (A9), pose persistence (A10) and physics-lite interface metrics (A11). Part B is a developability profile of ten items, B1 to B10, that runs on a CPU.

A1 asks whether the binding claim survives a predictor that the design loop never optimised against. Claude re-predicts each binder–target complex from sequence with at least one structure predictor not used in design or scoring, and two if available, with several seeds each. Examples include AF2-multimer, Boltz, Chai and Protenix/AF3-class tools. Two kinds of number are recorded. Interface confidence is given as ipTM, interface pAE and ipSAE. Agreement with the designed pose, meaning the intended binding geometry, is given as DockQ, interface RMSD and binder RMSD. A confident prediction in a different pose is a failure.

When only one independent predictor is available, Claude runs more seeds and labels section 1 of the dossier (the written validation report) "single-predictor". When none is available, it says so and reports A2, A3, A5 and A9 with the design-time predictor, marked not independent.

The last item, B10, names the work that goes to the lab whatever the computations show: expression, solubility and SEC, affinity and kinetics, a specificity panel, Tm, protease and serum stability, the structure of the complex, in-vitro immunogenicity and any PK.